**Q: I converted Claude Desktop setup steps into a Claude Code command for an MCP server. Where does that config get saved if I don't say anything, and can I change it?**

It goes to local scope by default. That holds whether you started from a URL, a launch command, or an `mcpServers` JSON block in the other client's instructions. To write it elsewhere, add `--scope project` or `--scope user`:

```bash
claude mcp add --scope user --transport http example https://mcp.example.com/mcp
```

Project-scoped entries are in `.mcp.json`, while local-scoped and user-scoped entries are in `~/.claude.json`. For a local stdio server, place `--scope` before the `--` separator, since it is one of Claude Code's own options and anything after the double dash is passed to the server.